**My laptop's Wi-Fi flakes out and my Claude API calls sometimes time out. I assumed my `APIStatusError` branch was the right place for that. Is it?**

No, that case has its own class. In the latest Claude API Python SDK, `anthropic.APIStatusError` is for error responses, meaning the API answered with something. A network failure or a timeout leaves you with no response, and the SDK represents that as `anthropic.APIConnectionError`. Add a separate branch:

```python
try:
    client.messages.create(
        model="claude-opus-5-6",
        max_tokens=1024,
        messages=[{"role": "user", "content": "Hello, Claude"}],
    )
except anthropic.APIConnectionError:
    print("Connection failed")
except anthropic.APIStatusError as e:
    print(e.status_code)
```

Streaming has one caveat: when the connection drops after a stream has begun, the `APIConnectionError` branch might not catch the resulting error.